**When a mod's pane gets the keyboard in VS Code**

Text in the prompt box, a turn still running, a question waiting for an answer, or focus outside the chat panel will each stop a Claude Code mod's pane from taking the keyboard in the VS Code extension. A mod also can't rely on shortcut keys there. Its buttons respond to a click, or to Enter when the button is focused, since the panel offers no button hotkeys. The request that those focus conditions govern is the `focus` field in a JavaScript call like `await $.ui.open({ id: 'hello-tabs', focus: true })`.